**Mapping queue states to values Claude Code understands**

Ife's print-shop scheduler reports jobs as `queued`, `running` or `done`. She passes those words straight through her Model Context Protocol (MCP) server, and Claude Code keeps treating healthy jobs as broken.

In the MCP tasks extension, a task is the handle a server returns for a long `tools/call`, and its required `status` has five allowed values: `working`, `input_required`, `completed`, `failed` and `cancelled`. Claude Code keeps polling with `tasks/get` while the status is `working`, so her `queued` and `running` both map to `working`, and `done` maps to `completed`.

An unknown value does different damage depending on when it arrives. In the initial task answer, it gives the `Unsupported result type` error. In a later `tasks/get` response, Claude Code asks the server to cancel the task and reports it to Claude as failed.